A parser for agent deployment and agent session entries in the Claude API's compliance activity feed, `GET /v1/compliance/activities`, can rely on an actor being present but has to tolerate gaps in other common fields. Two string fields, `id` and `created_at`, may be absent. The two organization fields, `organization_id` and `organization_uuid`, may be absent or set to null. The required field is `actor`, which takes one of twelve forms, among them `APIActor`, `UserActor` and `UnauthenticatedUserActor`.